A startup is about to launch a high-volume order-support agent for online shops on the Claude API. It has six tools today and expects more. The developer wants to keep token use under control without building everything on day one.

Claude Platform has four approaches to managing tool context, and this is a reasonable order for adopting them:

1. Enable prompt caching on tool definitions from the start, so repeated definitions cost less on later requests.
2. Add tool search, which loads definitions on demand, at 10 or more tools or when baseline context usage becomes noticeable.
3. Add context editing, which removes old `tool_result` blocks (tool outputs), once conversations run long enough that early results become irrelevant.
4. Consider programmatic tool calling, where Claude runs several calls in one script, if repetitive chains of small tool calls appear.

With six tools, launch begins at step 1.